# Rollout guide: version checks for Code session controls in Claude Desktop

Several sandbox and file-access behaviors in Code sessions depend on the version in use. Check each of these before relying on a setting.

| Behavior | Version condition |
|---|---|
| `blockReadsOutsideWorkingDirectories` key | Claude Desktop 1.46388.1 or later, and Claude Code v2.1.257 or later in the session |
| Sandbox warning in local sessions | Claude Desktop 18.19841.1 and later |
| The name `allowedEgressHosts` | Claude Desktop 19.28495.0 and later |
| Classifier approval in Auto mode | Claude Desktop 19.39161.0 or later |

**Is the read block active?** The key limits reads outside the session's folder and allowed roots. If the app can't install its current Claude Code engine and a session uses an engine older than v2.1.257 left on the device, that session has no block, and the app logs a warning.

**Will users see a failed sandbox?** On macOS and Linux, a **Claude Code notice** appears when the sandbox is on but doesn't start. Commands then run without its limits, and your collector receives no event. Unsandboxed sessions on Windows show no notice, and neither do devices where all shell commands fail because `bubblewrap` can't start.

**Which allowlist name?** Choose `coworkEgressAllowedHosts` before 19.28495.0, since earlier versions ignore the newer name. Choose it on a Claude apps gateway as well.

**Who approves reads without a sandbox?** When a shell command needs approval under the read block, Claude Code asks the user, including in bypass permissions mode. In Auto mode with the Claude API as provider, the safety classifier can approve instead, and it can also do so in Plan mode. If the user should be asked, turn off Auto mode.